A shareable link, an embed inside the user's product, and sharing with invited participants are the three routes by which a customer interview study launched by Claude can reach the people it is meant for. These launch options belong to the Perspective AI connector, which lets Claude design and field interviews moderated by an AI interviewer.